**Once the reviewer subagents report back, can my lead agent just apply whatever fixes they suggest? This is on Claude Managed Agents.**

Have it verify first. In a specialist team on Claude Managed Agents (beta), the lead checks each reviewer finding against the code before acting on it. After that it applies the fix, has the test writer re-run the tests, and keeps the design decisions and the final summary for itself. You state these duties in the lead's `system` prompt. An engineering lead's prompt can end with these sentences:

```
Merge and de-duplicate the reviewers' findings, check each against the code before acting on it, fix, and have Test writer re-run. Keep design decisions and the final summary for yourself.
```

"Test writer" is the `name` of the specialist agent that writes and runs the tests.